Server-side tools and agent infrastructure are two feature groups that Claude in Amazon Bedrock does not offer on its `bedrock-mantle` endpoint. The server-side tools group consists of code execution, web search, web fetch, and advisor. The agent infrastructure group consists of Agent Skills, the MCP connector, and programmatic tool calling. These limits do not describe Claude Managed Agents on Amazon Bedrock, which runs on its own endpoint.